A school's office manager wants Claude's help with newsletters, but she cannot get the sidebar running on the front-desk PC, which has a one-time-purchase copy of Word 2019. She tries her iPad next, with the same result.

Neither setup is supported. The Claude for Word add-in does not run on Word 2016 or 2019 perpetual or volume license, Word on iPad, or Word on Android. It also does not run on Microsoft 365 Word builds older than Version 2205 on Windows or version 16.61 on Mac.

Her options are the supported versions: Word on the web; Word on Windows with a Microsoft 365 subscription, Version 2205, build 15202.10000 or later; or Word on Mac, version 16.61, build 22040100 or later. The Mac version also needs macOS 13.3 or later, and on earlier macOS versions the alternative is Word on the web in a current browser.